`client.beta.environments.delete(environment.id)` removes a Claude Managed Agents environment, with one condition: no sessions may reference that environment. Sessions have their own delete method in the Ruby SDK, `client.beta.sessions.delete`, which takes a session ID. Both methods are in the beta namespace, and each accepts the ID of the object being deleted as its positional argument.

```ruby
# Only if no sessions reference it
client.beta.environments.delete(environment.id)

# Delete a session
client.beta.sessions.delete(session.id)
```